Jun, a data engineer at an agricultural research institute, is building a dashboard showing which skills administrators have singled out for scientists in the standalone Claude Science desktop app. His parser crashes whenever a list arrives as null.

His input is the Claude API's `GET /v1/compliance/activities`, where `ClaudeOrganizationSettingsUpdated` activities carry an `updates` array. Featured skills individually turned on for members are tracked by `claude_science_featured_skills_enabled_list_changed`, and those individually turned off by `claude_science_featured_skills_disabled_list_changed`. The id below is a placeholder:

```json
{
  "type": "claude_science_featured_skills_enabled_list_changed",
  "current_value": ["<skill id>"],
  "previous_value": null
}
```

For both types, `current_value` holds the ids of the featured skills immediately after the change and `previous_value` those immediately before, each as an optional array of strings or null. Because null or an empty list means none, Jun can convert null to an empty list.